`AnthropicBedrockMantleClient` is the C# SDK class needed to sign requests to Amazon Bedrock's `bedrock-mantle` endpoint with SigV4, the AWS request signature scheme. Python and TypeScript call the equivalent `AnthropicBedrockMantle`, and the remaining languages have names of their own:

| Language | Component for SigV4 |
| --- | --- |
| C# | `AnthropicBedrockMantleClient` |
| Go | `bedrock.NewMantleClient()` |
| Java | `BedrockMantleBackend` |
| PHP | `MantleClient` |
| Ruby | `Anthropic::BedrockMantleClient` |
| Rust | `bedrock_mantle::Client` |

The standard Anthropic client with a custom base URL is no substitute, as it supports only bearer tokens.